For governed, repeatable business analysis with Claude, the plugin marketplace on claude.com offers an entry built around Alteryx. According to its marketplace description, it lets a user locate Alteryx assets, get answers to business questions through Alteryx Auto Insights, and both build and run workflows. That entry is the plugin named simply Alteryx.